Analyst contact details and the headline rating each have a fixed place on the first page of an initiation report made with Anthropic's equity-research plugin. Every analyst is listed with a name, credentials such as Ph.D., CFA or M.D., an email address and a phone number. The rating appears in a gray header bar with this wording:

```
[OUTPERFORM / NEUTRAL / etc.] RECOMMENDATION / COMPANY UPDATE
```

Both elements are specified in the report template of the initiating-coverage skill in the anthropics/financial-services repository.